**Keeping crash text out of upload results**

During testing, Lucas saw a storage exception from his Claude connector's upload tool, and the message contained a full signed link. He wants deliberate errors to go through and accidental ones to stay generic.

For the experimental MCP File Uploads and Downloads extension, which can have breaking changes, the two upload handlers (`firstCall` and `secondCall` in TypeScript, `first_call` and `second_call` in Python) throw only the protocol errors meant to be sent, such as `-32602`. Every other exception becomes a `complete` result with `isError: true`. In Python with `mcp` 2.3.0, the `try` block around the handlers ends like this:

```python
except MCPError:
    raise
except Exception:
    return {
        "resultType": "complete",
        "isError": True,
        "content": [{"type": "text", "text": "The tool failed. It might have done part of its work."}],
    }
```

TypeScript rethrows `ProtocolError` the same way. When logging, Lucas records the error's type and not its text, because the text can hold a URL.